**Automated review in Enterprise Frontier Safeguards, as Salesforce's Meir Amiel describes it**

Meir Amiel, Salesforce's President and Chief Trust and Infrastructure Officer, set out a principle in an interview Anthropic published on December 18, 2026: when AI models gain capability, the bar for the system around them has to rise as well. Security, privacy, and controls, he said, must be part of the architecture from the beginning.

Such an architecture has two jobs in Amiel's view, and he insisted that it deliver both "at equal weight." The first is to guard against the most serious risks that come with frontier models. The second is to protect what customers are accountable for every day: the privacy of their data, their regulatory obligations, and their ability to run, audit, and attest to their own controls. Salesforce, he explained, "didn't want to solve one problem by creating another."

Amiel's concrete example was automated review in Claude's Enterprise Frontier Safeguards. By his description, the review is designed to be "machine-only and ephemeral." He spelled out what happens to the data: customer content is analyzed in memory for the task, and the review system does not retain it. The output is restricted on purpose. It consists of defined findings and operational signals and does not include customer content.

His assessment of this design was favorable but qualified. Amiel called it meaningful progress toward the kind of architecture enterprises need, one that advances safety while preserving customer privacy and control. He also said that more work remains before the full trust expectations of some organizations are met, and he described the design as "an important step forward."